At a family dinner in Oregon in May 2025, three relatives discussed joining a drawing for a free Claude subscription: a 17-year-old nephew, an aunt whose husband worked at Anthropic, and a retired family friend who had never used Claude.

The Claude 4 Invite Sweepstakes, Anthropic's referral promotion from May 22 to June 4, 2025, set three requirements. A participant needed a registered Claude.ai account, had to live in an eligible location, and had to be at least 18 years old. Employees of Anthropic, PBC and its affiliates, along with their immediate family members, were not eligible. The nephew was too young, and the aunt was excluded through her husband's job. The retired friend lived in an eligible place, since only Florida, New York and Rhode Island were excluded within the United States, but he first needed a registered Claude.ai account.